A support ticket at an architecture practice quotes a single string starting with `btgt_` and asks the developer to look up that link between Claude and a Slack channel. The string alone isn't enough.

It identifies a Bundle target in the Claude Tag API, the record of one Bundle attached to one Slack channel or workspace. A target doesn't hold its Bundle's ID, and requests for it need both IDs. With the Python SDK, the target ID comes first and the Bundle ID goes in `bundle_id`:

```python
client = anthropic.Anthropic()

target = client.beta.organization.claude_tag.bundles.targets.retrieve(
    "btgt_011CZkZpBv9yQd6wKhAr8MnU1CZkZwPd5fSj8tMxUr3ZcH",
    bundle_id="capp_011CZkZjLP1cWxj5EtMmdgbq",
)

print(target.type)
```

The ticket form should collect both values. The Claude Tag API is in beta and serves Claude Enterprise organizations only.